Different teams at Mei's agency want Claude's feedback at different moments. The backend team wants it on every change, the marketing site team wants one look per pull request, and the data team wants it only when they ask.

In Claude Code Review, each repository has a **Review runs** setting that chooses when its pull requests get reviewed. An Owner or Claude Ship admin sets it in **Organization settings > Claude Ship**, picking one of three options: **Once after PR creation**, **After every push**, or **Manual (@claude review)**. Mei can give the backend repository After every push, the marketing site Once after PR creation, and the data repository Manual.

One rule holds no matter which option she picks: automatic reviews skip draft pull requests and pull requests from forks. Teams working in drafts shouldn't expect an automatic review there.